The `Speed` property of `MessageCreateParams` selects fast mode in the Claude C# SDK when it is set to `Speed.Fast`. The request goes through the non-beta `client.Messages.Create` method, with types from `Anthropic.Models.Messages`. This call uses the model `claude-opus-5-5`:

```csharp
var response = await client.Messages.Create(new MessageCreateParams {
    Model = "claude-opus-5-5",
    MaxTokens = 4096,
    Speed = Speed.Fast,
    Messages = [new UserMessageParam { Content = "Suggest a title for this article." }],
});
```